**We split scanned contracts into 100-page chunks before sending them to the Claude API. Is 100 still the most one request can hold?**

That number was the earlier media limit. On March 13, 2026, Anthropic raised it from 100 to 600 images or PDF pages for each request. The increase came with a condition: it applied when using the 1M token context window. On the same date, that window came out of beta for Claude Opus 4.6 and Claude Sonnet 4.6, at standard pricing and with no beta header required. Under those terms, a 550-page PDF fell within the media limit of a single request, while a 700-page one exceeded 600 and still had to be divided.